Claude Fable 5.1 may space out independent tool calls, one to a turn, when it runs inside a coding or computer-use loop. Custom coding agents, bash-and-editor harnesses and computer use are the settings where this appears. The trigger is a task that implies the next independent calls without explicitly requesting them. Answer quality is unaffected. The cost falls elsewhere: each additional turn consumes tokens, adds a round trip to the Claude API, and lengthens wall-clock time.